**So Claude replaced Intuit's own tax engine in TurboTax and handles the tax knowledge by itself, correct?**

That isn't how it works. According to Anthropic's case study on Intuit, the company combines Claude's natural language capabilities with its own proprietary tax knowledge engine. That engine codifies more than 100,000 pages, including descriptions and interpretations of the tax code. Anthropic says the pairing lets Intuit give consumers more comprehensive, precise and helpful generative AI-powered explanations throughout the tax filing experience. Intuit's domain expertise and engine remain part of the system alongside Claude.